A Data Subject Access Request (DSAR) cannot be completed without knowing every place user data lives. For that reason, an empty or stale systems list is something Claude is instructed to flag when running Anthropic's privacy-legal dsar-response skill. The list sits alongside the identity verification method, the response SLA, and the split between who handles routine requests and who gets escalated, all under the `## DSAR process` heading of this configuration file:

```
~/.claude/plugins/config/claude-for-legal/privacy-legal/CLAUDE.md
```